Teachers using a worksheet-generator site click a link to fetch the PDFs that agents make for them. The developer intends to revert tonight's deployment first and gather those PDFs tomorrow.

That order is backward if the site uses the Files API on self-hosted Claude Managed Agents 0.20.0, because the old release can't serve those outputs. Everything below happens while 0.20.0 is still running:

1. Stop giving agents work.
2. Let sessions finish.
3. Download the outputs that are needed.
4. Have clients stop sending the `self-hosted-files-2026-12-09` beta.

The beta comes out last, once the downloads are complete. It can't be left in place, since the old release can refuse it. The redeploy of the older release follows these four steps.